"I don't have our templates with me today," a shift supervisor says partway through setting up an assistant for his fabrication shop. He wonders whether he has to stop, hunt down the files and start again tomorrow.

He doesn't. The onboarding interview of the Claude for Manufacturing plugin is designed to be answerable in one sitting, and every one of its groups of questions can be deferred. When the supervisor defers Templates (group 9), the `onboarding` skill puts that group on the gaps list, the record of what is still missing, and names the skills that the gap affects. He can then see what the missing templates limit. The same holds for any other group, from Systems to Commercial rates, because nothing in the interview blocks setup.